Wondr Health, a digital health company with an employer-sponsored weight management program, began its AI coaching work with onboarding. Participants who don't find their footing early can drop off before the program has a chance to work, which is a loss for their health, for the employer paying for the benefit and for Wondr's retention. The company's coaches were also stretched thin. They fielded high-volume, repetitive questions while needing to analyze data across systems to understand a single participant's situation.